Access to the Claude API is mandatory when evaluating a pull request with the SAST (Static Application Security Testing) Evaluation Tool from anthropics/claude-code-security-review, and the environment variable that supplies it is `ANTHROPIC_API_KEY`. GitHub API rate limits are a separate concern. For those, the tool's README recommends, without requiring it, setting a second environment variable named `GITHUB_TOKEN`.